`temperature`, `top_p` and `top_k`, the sampling parameters, must be left out of Messages API requests to Claude Sonnet 5.6. A related rule covers prefill, the practice of finishing the `messages` list with an assistant turn written by the caller; that is also disallowed. In the C# and Go SDKs the list is named `Messages`. Each of these two mistakes, on its own, can cause `claude-sonnet-5-6` to respond with a 400 error.